`ContentBlock` in the Anthropic C# SDK wraps a union of block types rather than being one of them. Code reading a Claude response reaches the concrete type by either of two routes. The `TryPick*` methods, for example `TryPickText`, narrow the union one block at a time. The LINQ route unwraps each block to its variant object with `.Value` and then filters with `OfType<T>()`:

```csharp
var texts = response.Content.Select(b => b.Value).OfType<TextBlock>();
var thoughts = response.Content.Select(b => b.Value).OfType<ThinkingBlock>();
```